Adspirer Social Ads, a paid social agent for Meta Ads and TikTok Ads in the Claude marketplace, runs conversion-tracking audits. The audits cover three tracking mechanisms: the Meta Pixel, the Conversions API and the TikTok Pixel. Its listing gives the purpose as "so you know the numbers are real before you act on them."